**Does my `AbovePrompt` tree still wipe out other mods' output in Claude Code?**

I remember that returning a tree for the band above the prompt replaced whatever other mods drew there. Do I still need the `await next(e)` workaround?

**Answer:** Only if you support older releases. Before Claude Code v2.1.323, all mods shared one drawing in the band, the strip directly above the prompt input, and your tree replaced what the mods running after yours drew. From v2.1.323 on, each mod gets its own row.

To cover both, have your `ui.render` hook put the result of `await next(e)` among the children of a `Box` that stays valid. On v2.1.323 or later, that child doesn't draw other mods' rows.